**Q: Two agents, both on `limited` networking. One declares its dependencies in the environment, the other installs them on the fly. Same package manager setting for both?**

They need different values in Claude Managed Agents (beta).

For the first agent, the environment's `packages` setting (`Packages` in C# and Go) lists packages, and that requires `allow_package_managers` to be `true`.

For the second, which installs packages while it runs, keep `allow_package_managers` at `false` and put only the registry hosts it needs in `allowed_hosts`, the environment's host allowlist. That route is narrower: turning the option on opens all the package manager hosts to sandbox code, including every repository and path on `github.com`, `gitlab.com`, and `bitbucket.org`, where anyone can publish content and sandbox code can upload files.